**What rule should go in my agent's instructions for recognizing the Claude Platform docs tools?**

Write the rule around the server name, not the tool name. A tool belongs to the Claude Platform docs MCP server only if its server's name contains `claude-platform`. Any other server's `search_docs` is a different tool, even though it has the same name.

In Claude Code, the full name starts with `mcp__` followed by the server name:

```text
mcp__claude-platform-docs__search_docs
```

Here the server is `claude-platform-docs`, which passes the test. That name is one example, so match on containing `claude-platform`, not on the exact string. When no tool passes, have the agent read the docs with `curl` or a web fetch tool; docs URLs ending in `.md` return Markdown.